On Claude Platform, the Safety Cases API fills a gap that the bucket copy of a Safety Case can leave. A Safety Case is Anthropic's request, in Enterprise Frontier Safeguards (beta), that your team investigate a set of messages. After it closes, its JSON file in your Case bucket may show `status.reason` as `null`, even if Anthropic has your response. Reading that Safety Case through the API always yields a reason, which tells you why it closed.